**The reasoning count is bigger than the visible text**

Noor, a QA engineer, is testing a TypeScript Agent SDK app. She counted the tokens in the thinking text that came back in a response, compared her figure with the number the SDK reported, and is about to file a bug because the reported number is larger.

The mismatch is expected. In `Usage`, the token statistics type, `output_tokens_details.thinking_tokens` covers the raw reasoning the model produced, which can be longer than the thinking text returned in the response body. The API computes the value by re-tokenizing that raw text, so it can also differ from the model's exact generation count by a few tokens.

Noor's test should not assert that the count equals the length of the returned thinking text. Any check on a total belongs on `output_tokens`, the authoritative figure. `output_tokens_details` requires TypeScript SDK v0.3.228 or later.